Restoring self-hosted Claude Managed Agents on Kubernetes requires knowing the database name, the role, and how to connect. All of this comes from a connection string, which needs two adjustments: drop the password, since the command asks for it, and change any certificate path to a local copy of the certificate. The string is found in the server values file under `migrate.database.url`, with `database.url` as the fallback when that setting is absent.